At a planning meeting, a nonprofit director noticed that everyone said "let's use AI for this" while apparently picturing different arrangements. She wanted a shared vocabulary for the different ways a person and an AI system can work together.

Claude Academy's course "AI Fluency: Framework & Foundations" supplies one. It names three key ways people collaborate with AI: Automation, Augmentation, and Agency. They are introduced in the lesson that follows the course introduction, the one exploring why AI Fluency matters today. That lesson also presents the core competencies of the AI Fluency Framework, the "4Ds" of Delegation, Description, Discernment, and Diligence. The director can take that lesson to learn the three terms, keeping in mind that they form a separate list from the four competencies.